**Q: When can I skip the gateway, runtime, observability platform and the rest of the agent infrastructure?**

Anthropic's article "Don't let infrastructure slow down your agent build" gives four cases where you might not ask for everything up front. One is that you're still deciding whether the use case is worth it. Another is a task that is a single model call with no tools, where a spreadsheet of inputs and expected outputs and a short script are enough. If the agent only reads static documents, Anthropic recommends one of its agentic products, like Claude Code. Finally, if you want an early win and the security and compliance risks are low, scheduled tasks in Claude.ai or other simple workflows and agents can achieve a lot.